**I already have an MCP credential for a server, and now I'm adding a `wag` one for the same URL. Does the workload authorization grant get special priority?**

It gets no special treatment. A `wag` credential is the beta credential type in Claude Managed Agents that lets an agent call an MCP server under its own identity. When another credential matches the same server, it obeys exactly the rules that govern other MCP credentials.

That holds in both situations where an overlap can occur: duplicates inside a single vault, and matching credentials spread across several vaults that a session references. Whatever you know about how your existing MCP credentials behave in those two cases carries over to `wag` unchanged.